**Tasks start but shell commands fail on Windows (`0x80070569`)**

A Windows user of Claude Desktop may find that tasks begin normally while Claude's shell commands inside them fail, and that advanced file analysis in Chat is broken too. Both depend on one virtual machine, and a user-rights policy can keep it from starting. The error description holds the code `0x80070569` and can be copied with the **Copy details** button. That button belongs to the banner that reports the problem, **A Windows security policy is blocking Claude's workspace**, which standard and third-party (3P) installs both display.